`content` and `usage` are two properties of the message that `client.messages.create()` returns in the Anthropic TypeScript SDK. The first is an array of blocks, each with a `type`, and blocks of type `"text"` carry their text in `block.text`. The second gives the exact token usage of that Claude API request as `input_tokens` and `output_tokens`.

```typescript
const client = new Anthropic();

const message = await client.messages.create({
  max_tokens: 1024,
  messages: [{ role: "user", content: "Hello, Claude" }],
  model: "claude-opus-5-6"
});

for (const block of message.content) {
  if (block.type === "text") {
    console.log(block.text);
  }
}
console.log(message.usage);
// { input_tokens: 25, output_tokens: 13 }
```